bunq is a neobank, meaning a bank whose customers do their banking through an app, and it is the second-largest in Europe. Ali Niknam founded it in 2012 to serve people and businesses with an international lifestyle. According to Anthropic's customer story about the company, bunq has 20 million users across Europe, who spend, save, budget and invest through a single app.